What does Anthropic actually see when a pod logs in? The builder of a podcast-ad script writer on Azure Kubernetes Service (AKS) needs real claim values and is unsure which token to open.

On the Entra-mediated path of Workload Identity Federation (WIF), the federation rule evaluates the Microsoft Entra token returned by the `client_credentials` exchange, never the projected file at `AZURE_FEDERATED_TOKEN_FILE`. Fetch the Entra token from inside a pod labeled `azure.workload.identity/use: "true"` and decode it:

```json
{
  "iss": "https://login.microsoftonline.com/<TENANT_ID>/v2.0",
  "sub": "9f8e7d6c-1a2b-3c4d-5e6f-...",
  "aud": "<APP_ID>",
  "oid": "9f8e7d6c-1a2b-3c4d-5e6f-...",
  "tid": "<TENANT_ID>",
  "azp": "<IDENTITY_CLIENT_ID>",
  "ver": "2.0",
  "exp": 1775527120
}
```

The shape matches tokens from the managed identity path on VMs or App Service. Both `sub` and `oid` hold the managed identity's object ID. `aud` is the client ID of the app registration representing the Claude API audience, and `azp` is the identity's client ID, equal to `AZURE_CLIENT_ID`.